A reader who matches keywords will miss a "late fee" written as a "carrying charge", and can also be caught by defined-term indirection or a negation trap. Another way to go wrong is to present a term as current after an amendment has superseded it. The authors of the Claude for Healthcare contracts skill test each candidate extraction model for both failures, with one rubric and verified answer keys. They call the two adversarial corpora paraphrase recall and amendment-chain resolution, in that order.